A bike-share company has a support bot that answers riders with Claude. To see the traffic, its developer patched the internals of the HTTP library, and she dislikes depending on that patch. She wants a supported place to run her own code just before a request leaves and just after the answer arrives.

The Anthropic SDK provides that place: a middleware hook, also called an interceptor. The hook runs her code before the HTTP client sends a request and again after the HTTP client receives the response. Her code isn't limited to observing. Each middleware can inspect or replace the request on the way out, and it can inspect or replace the response on the way back.

In Python she registers her function when she creates the client, with the `middleware` argument of `Anthropic`. The function runs on every attempt, including the SDK's automatic retries.